A person who uses Claude for Government without an admin role and needs to contact Anthropic Support will find the prioritized support path closed to them. The way to get help is to have someone with access file the request on the user's behalf. The people who can do that are the Claude for Government Desktop Org Admins and the Tenant Admins.